`agent_id` and `claude_project_id` are optional fields on `ccr_session_created`, the Compliance API activity (`GET /v1/compliance/activities`) for a newly created Claude Code session. `agent_id`, such as "cagt_01HX...", names the Claude Code agent attached to the session, and it is omitted when the session was created without an agent. `claude_project_id`, such as "claude_proj_01HX...", names the Claude project given at creation, and it is omitted when no project was named at that point.